A tooling team ships an internal launcher that starts Claude Code for their developers. When a session ends, the hint about how to pick it up again should point people back to the launcher, since that is the program they use.

Claude Code 2.1.323 added `CLAUDE_CODE_RESUME_HINT_COMMAND` for this case. It is meant for a program that starts Claude Code. When that program sets the variable, the exit hint, the message shown on leaving a session, names the program's own resume command. The team has their launcher set `CLAUDE_CODE_RESUME_HINT_COMMAND` to its resume command when it starts Claude Code, and developers on 2.1.323 or later then see that command in the exit hint.